**What value makes Claude Desktop 3P use Claude Platform on AWS?**

Use `anthropicAws`. An organization selects Claude Platform on AWS as its inference provider by setting `inferenceProvider` to `anthropicAws`. The setting is for Claude Desktop on third-party (3P), which routes model inference through a provider that the organization configures. Anthropic announced this provider in its changelog on December 10, 2026, and it is available starting in Claude Desktop version 19.9903.0. The same announcement introduced a second value, `anthropicGoogleCloud`, which selects a different provider, Claude Models on Google Cloud (Anthropic managed), so `anthropicAws` is the one to pick for AWS.